Omar maintains a large application that is being upgraded, one unit at a time. Under deadline pressure, he is tempted to start every unit at once and wonders whether the trial run has been done.

The Code Modernization plugin for Claude Code answers through its uplift stage. The artifacts there are `DELTA_CATALOG.md`, `BASELINE.md`, `PLAYBOOK.md` and `modernized/$system-uplifted/UPLIFT_NOTES.md`, where `$system` is the system's name. The notes record, per unit, whether it builds on target and whether the baseline was reproduced. The file that settles Omar's question is `PLAYBOOK.md`: no playbook means the pilot has not happened, so the fan-out across the other units must not happen. The plugin's `modernize-status` command shows whether that file is present, so Omar checks it first.